Priya builds a barcode inventory app for a bookshop chain. Her iPhone is plugged into her Mac, and she asks Claude in Claude Code Desktop to open the app on that phone and tap through the stock screen.

Claude can't do that. The iOS Simulator pane, which streams Apple's iOS Simulator next to the conversation, works with simulated devices only, and Claude can't control a physical iPhone or iPad. Priya can ask Claude to run the app on a simulated iPhone instead, then watch it test or tap through the screens herself.

The pane is in public beta in Claude Code Desktop on macOS, on Pro, Max, Ultra, Team, and Enterprise plans. Enterprise organizations with a HIPAA configuration enabled and users of a third-party provider don't have it.